`/compliance` is the check that client-facing output routes through in the Claude for Financial Advisors plugin. Its design rules say that if a skill produces something a client might see, the skill must say so and point at the compliance check. A further rule, "Degrade gracefully," covers missing connectors: when a connector is not available, a skill falls back to paste or upload rather than failing.